**What exactly goes in `usage` when logging eval cases? I assumed a token total for the whole run was fine.**

A run-level total falls short for hill-climbing, the loop of changing a Claude-powered app and rerunning a fixed eval. In the `/claude-api hillclimb` flow, `usage` is recorded for each case and covers three kinds of token counts: input, output and cache. It sits beside the case's full transcript, `model` and grade dict. The same reasoning applies to scores: a runner that reports only one aggregate score does not capture enough. Note too that the target of a hill-climb is often lower cost or latency with quality held steady, rather than a higher quality score.